**Limiting the risk of a key passed to an SSH host**

A root user on an SSH host, or the same user account that the session uses there, can obtain the key that Claude Desktop hands over for a Code session on Claude Platform on AWS. The app passes the API key or the helper script's printed key to the host whenever no launcher is in place. Two precautions address this: favor a helper script whose output is a short-term key, and keep untrusted machines out of `sshHostAllowlist`.